**`claude-plugins-official` in Claude Code settings**

`claude-plugins-official` is Anthropic's official plugin marketplace for Claude Code. It needs no `extraKnownMarketplaces` entry when `enabledPlugins` sets one of its plugins to `true`, because the `name@claude-plugins-official` entry declares the marketplace on its own, wherever these keys apply. In this example, `name` stands for the plugin's name:

```json
{ "enabledPlugins": { "name@claude-plugins-official": true } }
```

An administrator who enables none of its plugins but wants it registered on every machine must add an explicit `extraKnownMarketplaces` entry.